**To use Claude Cowork with my startup's tools, I assume I'd have to build and maintain the integrations myself?**

Anthropic's "The founder's playbook: Building an AI-native startup" says otherwise. According to the playbook, Claude Cowork integrates with the interconnected systems a startup runs on without needing someone to build and maintain those integrations. The systems it names are the project management tool, the communication stack and the data sources. The point arises in its discussion of workflow automation, where recurring operational tasks are configured to run automatically. The playbook also notes who would otherwise be building and maintaining integrations: in Day Zero startups, that someone is almost always the founder.